**I just opened the computer-use-best-practices folder in Anthropic's claude-quickstarts repo and I'm a bit lost. Where do the settings and prompts live, and is there a starter file I can use for my own overrides?**

Two top-level files cover this. `constants.py` holds the `Config` dataclass, the `cfg` instance created from it, the prompts, and derived sets. When you see a setting written as `cfg.image_prune_strategy` or `cfg.enable_autocompaction`, it refers to that `cfg` object.

The starter file is `config.example.toml`, a template for `CU_CONFIG` overrides. So read `constants.py` to learn what the configuration object and prompts look like, and begin from `config.example.toml` when you want to override values. Both files sit at the top of the computer-use-best-practices project, beside the `computer_use/`, `sandbox/` and `dev_ui/` directories.